A university's course-planning team limits Claude in Slack to certain URL paths on the catalog server. A developer wants the weekly summary to show whether the set of paths grew, and searches the logged events for the URL strings without finding any.

The Claude Tag Activity Feed reports a number in their place. In `ccr_agent_proxy_rule_created` and `ccr_agent_proxy_rule_updated`, which describe a domain entry after it is added or changed, `path_pattern_count` holds the number of path patterns. No rule event holds the text of a path pattern. The summary can compare `path_pattern_count` with the value in the previous event that has the same `rule_id` and report, for example, that the count went from 2 to 3. For the current wording of the patterns, read the domain entry. The Claude Tag API is in beta and open to Claude Enterprise organizations only.